If a user asks why something disappeared early from an eval-based latency search on a Claude API workload, the report has a place to answer. It lists whatever the first pass dropped and gives the number behind each drop, a pass being an interleaved run of configurations over the same tasks with the baseline included. It also states what was left out. This record is kept under the added heading "combinations by configurations".